`onSessionJoin()`, `onSessionLeave()` and `onError()` are the three session event callbacks that the `BotDelegate` class overrides from `IZoomVideoSDKDelegate`, the Zoom Video SDK's delegate interface, in the Zoom plugin's Linux example. The first two take no arguments. The third receives a `ZoomVideoSDKErrors` value named `errorCode` and an integer named `detailErrorCode`.

```cpp
// Session events
virtual void onSessionJoin() override;
virtual void onSessionLeave() override;
virtual void onError(ZoomVideoSDKErrors errorCode, int detailErrorCode) override;
```